A print shop's order assistant has an in-house action for starting large poster runs, and the owner had configured a rule for when it may be used. After a Java helper copied the tool list, fixed a typo and saved it, the rule was gone.

The helper copied only some properties of each tool. In Claude Managed Agents (beta), an update to an agent or to a session must include each custom tool's `permission_policy`. A custom tool that is sent without it goes back to `always_allow`.

The field is named `permissionPolicy` in Java and PHP and `PermissionPolicy` in C# and Go. The fix is to resend the poster tool with its policy included. Any code that reads tools and sends them back should check that the outgoing request still contains the field for every custom tool.